Marketing at a ferry company renames "crossings" to "sailings", and a developer updates the wording of one tool in the Claude Fable 5.1 ticket assistant:

```
name:         search_trips
description:  "Lists crossings for a date"  ->  "Lists sailings for a date"
input_schema: unchanged
```

Conversations already in progress stop matching their earlier reasoning. Preserved thinking lets Claude's `thinking` blocks be replayed only if the prefix check finds the conversation before them unchanged, and tools are part of that comparison. Each tool is compared as its full definition: name, description and `input_schema` together. One reworded description on one tool invalidates every thinking block minted before the change, reported as `prefix_binding_mismatch` with `pattern=tool_schema_changed`.

The fix is to freeze each tool's text for the life of a conversation, so open chats keep "crossings" and only new chats get "sailings".